# Glossary: Extended Thinking Terms in the Claude API

**Extended thinking.** A Claude API feature in which the response can hold `thinking` blocks alongside the `text` blocks of the answer. The `thinking` request parameter configures it.

**Adaptive thinking.** The mode requested with `thinking={"type": "adaptive"}`. It is the recommended choice for Fable / Mythos 5/5.1/5.2, Opus 4.6 and later, and Sonnet 4.6 and later. Claude Haiku 5.5 supports no other mode and has it on by default.

**Thinking budget.** The setting that older Claude models use in place of adaptive thinking, written `thinking: {type: "enabled", budget_tokens: N}`. The number `N` has a minimum of 1024 and must be smaller than `max_tokens`.

**Effort.** The value of `output_config.effort`, chosen from `low`, `medium`, `high`, `xhigh` and `max`. A request that sets no effort gets `high` on Claude Opus 5. The same request gets `medium` on Claude Opus 5.5, Claude Opus 5.6 and Claude Sonnet 5.6.

**Always-on thinking.** The behavior of Claude Opus 5.6, Claude Sonnet 5.6 and Claude Opus 5.5. These three models answer a thinking budget with a 400 and answer `{"type": "disabled"}` with a 400 as well. Effort is therefore the control for thinking depth, as in the Python argument `output_config={"effort": "high"}`.

**Display.** A key inside the `thinking` object that decides whether thinking text comes back. Its default is omitted on Fable 5/5.1/5.2, Mythos 5/5.1/5.2, Opus 4.7 and later, and Sonnet 5 and later, which leaves the thinking text empty. Summarized text is an opt-in:

```python
thinking={"type": "adaptive", "display": "summarized"}
```